https://admin.claude.com/api-keys is the address for creating and deleting admin keys that work across all organizations under a parent organization. In admin.claude.com's navigation, the page sits under **Identity and access**. A parent organization can create such a key only if it is enrolled in Centralized Management and includes a Claude Enterprise organization. If either condition is unmet, create a key in each organization instead.